Stopping a tool call that is still running requires the client to tell the server somehow. When the MCP Inspector is connected to a server in the legacy protocol era, meaning any Model Context Protocol behavior that predates the 2026-07-28 revision, it delivers that signal as a notification. The notification's method name is `notifications/cancelled`. A developer debugging a legacy server should therefore expect that message whenever a pending `tools/call` is cancelled from the Inspector.